**The calculation pass in the S&P Global tear-sheet skill**

The tear-sheet skill belongs to the partner-built S&P Global plugin in Anthropic's anthropics/financial-services GitHub repository. It produces a short company profile as a Word document, using S&P Capital IQ data pulled through the S&P Global MCP tools, also known as the Kensho LLM-ready API. Retrieval and arithmetic are kept apart. Once data collection is complete and the intermediate files are written, Step 3b instructs Claude to read all of those files back into context and compute every derived metric in a single dedicated pass. The step is calculation-only, so no new MCP queries are made.

Five families of metrics come out of the pass:

- **Margins:** Gross Margin %, EBITDA Margin %, FCF (free cash flow) Margin % and Operating Margin %.
- **Growth rates:** year-over-year (YoY) growth in revenue, segment revenue and EPS (earnings per share).
- **Efficiency ratios:** FCF Conversion (FCF/EBITDA), R&D as % of Revenue and Capex as % of Revenue.
- **Capital structure:** Net Debt (Total Debt − Cash & Equivalents) and Net Debt / EBITDA.
- **Segment mix:** each segment's revenue as a % of consolidated total revenue.

Validation happens in the same pass. Claude is told to confirm that EBITDA Margin = EBITDA / Revenue, that Gross Margin = Gross Profit / Revenue, and likewise for the other margins. Where a margin disagrees with the raw numbers, the computation from raw components is the one to use. Growth is checked as (Current − Prior) / Prior, and pre-computed growth rates are not relied on when the underlying values are available.

The results go to `/tmp/tear-sheet/calculations.csv`, which has four columns:

```
metric,value,formula,components
```